Mounting files in the sandbox is what makes uploaded material available to an agent in Claude Managed Agents (beta). The developer uploads the files and mounts them in the sandbox, where the agent can read and process them. This is the input direction. Deliverables travel the other way: the agent writes its output files to `/mnt/session/outputs/` inside the sandbox, and the developer retrieves them through the Files API.